`main.go` holds the Go Model Context Protocol (MCP) weather server. It opens with `package main`, imports eight standard library packages plus the MCP Go SDK, and declares two constants. `NWSAPIBase` is the base URL of the National Weather Service API, and `UserAgent` is the value sent in the `User-Agent` header.

```go
package main

import (
	"cmp"
	"context"
	"encoding/json"
	"fmt"
	"io"
	"log"
	"net/http"
	"strings"

	"github.com/modelcontextprotocol/go-sdk/mcp"
)

const (
	NWSAPIBase = "https://api.weather.gov"
	UserAgent  = "weather-app/1.0"
)
```